# Which command answers your question? A guide for single-agent-loop users

Anthropic's `single-agent-loop` skill, published in the `single-agent-loop-kit` repository, moves a router-and-subagents system toward one agent loop that loads skills and tools on demand. Several of the commands it hands work to answer questions that sound alike. This guide separates four of them, using the skill's own account of what each does.

**"Were some of these instructions written for an older model?"** Choose `/claude-api prompt-audit`. Its job is to find instructions of exactly that kind.

**"I need a skill written, or an existing one checked."** Choose `/skill-creator`, which writes and audits skills. It is a plugin, and the install command is:

```
/plugin install skill-creator@claude-plugins-official
```

**"What does each skill cost, and how often is it used?"** Choose `/skill-doctor`. For every skill, it shows both the cost and the frequency of use.

**"Where is the spend going?"** First ask whether the design is still changing. The skill assigns `/claude-api cost-optimize` to profiling spend once the design has settled.

Two pairs are easy to confuse. Both `/skill-doctor` and `/claude-api cost-optimize` touch on cost, but the first reports skill by skill and adds usage, while the second profiles spend and is tied to a settled design. Auditing appears twice as well: `/claude-api prompt-audit` hunts for instructions aimed at older models, and `/skill-creator` audits skills in addition to writing them.